Devon, a production planner covering for a colleague on leave, knows the plant gets its daily numbers from Claude but has no idea what to type to get them.

With the Claude for Manufacturing plugin installed, nothing has to be memorized: describing the need lets the right skill pick it up. The morning-plant-pulse skill, which builds the morning production report and refreshes the site's Operations Command Center dashboard, is meant to be used when someone says phrases such as these:

- "run the morning pulse"
- "do the overnight report"
- "morning plant pulse"
- "update the operations dashboard"

The skill also applies when someone schedules the daily production run. Devon can type "do the overnight report," and the chain that joins last night's exports, computes the report and publishes the dashboard is the one that answers.